The second rung of the Connector options step, in the `onboarding` skill of the Claude for Manufacturing plugin, handles a system that has no row in the plugin's registry of known systems. Claude is told to search for an MCP server published by the vendor. A result is acceptable only if it is on the vendor's own domain or linked from the vendor's own documentation. The report then gives the vendor, the URL and the documentation page it came from, along with any beta, preview or labs label exactly as the vendor states it.